Turning on a terse mode partway through a Claude API chat in TypeScript can be done without touching the cached system prompt. The unchanged prompt stays in `system` with `cache_control`, and the new instruction follows the latest user turn. On a supporting model, an ordinary `client.messages.create` call handles this with no beta header, through a mid-conversation system message.

```typescript
const response = await client.messages.create({
  model: MODEL_ID, // must support mid-conversation system messages
  max_tokens: 16000,
  system: [
    { type: "text", text: STABLE_SYSTEM, cache_control: { type: "ephemeral" } }, // unchanged prompt
  ],
  messages: [
    ...history, // earlier turns
    { role: "user", content: userMessage },
    { role: "system", content: "Terse mode enabled - keep responses under 40 words." },
  ],
});
```